**Q: My cost per lead keeps creeping up. I assume that means either I should spend more to push through it or the campaign is broken?**

A: Neither follows, according to the diagnostics reference of the ad-manager skill in Anthropic's Small Business plugin. If spend and cost per result are rising together, the audience is running out, and more budget buys worse results rather than more of the same. The reference calls this "the most common misread in the whole discipline." If results are steady while cost per result rises slowly, the cause is usually auction pressure, meaning competitors are bidding more, not a broken campaign. That says the channel is getting more expensive, which the reference treats as a pricing conversation rather than an optimization one.